A local copy of a file from a Claude Managed Agents session (beta) is written in Ruby with `File.binwrite`, which needs a destination name and the file's data. That data comes from calling `.read` on downloaded content. The content itself is the return value of `client.beta.files.download`, which is given a file ID such as the first entry in the session's file listing.

```ruby
files = client.beta.files.list(scope_id: "sesn_abc123", betas: ["managed-agents-2026-04-01"])

content = client.beta.files.download(files.data[0].id)
File.binwrite("output.txt", content.read)
```